An IT administrator at an architecture studio keeps a hand-edited spreadsheet of the Slack workspaces where Claude has been set up. It drifts out of date, and she wants one terminal command that shows the current list.

The Claude API has a beta Claude Tag method for this, List Slack Workspaces. It returns the set-up Slack workspaces that the organization owns, newest first by `created_at`. With her API key stored in the environment variable `ANTHROPIC_API_KEY`, she can run:

```bash
curl https://api.anthropic.com/v1/organizations/claude_tag/slack_workspaces \
    -H 'anthropic-version: 2026-10-21' \
    -H 'anthropic-beta: experimental-claude-tag-2026-10-21' \
    -H "Authorization: Bearer $ANTHROPIC_API_KEY"
```

This is a GET request with three headers: the API version, the Claude Tag beta name and the key as a bearer token. Each page holds 20 workspaces by default, and the `limit` query parameter accepts 1 to 100. A non-null `next_page` in the response is the cursor for the following page.